**MCP compared with skills in Claude Code**

MCP is a protocol for connecting Claude to external services. In Claude Code it provides purpose-built tools and data access for an external system, with the MCP server handling the connection and authentication. Slack integration, database queries, and browser control are examples. Skills provide something different: knowledge, workflows, and reference material, such as a code review checklist, a deploy workflow, or an API style guide.